**Promptable despite covering one field**

Promptable status on Claude Platform, which applies when your own customers give Claude open-ended instructions and get open-ended output, survives a restriction to a single field. An assistant that handles only legal research is the example. It stays promptable under two conditions: end customers can ask in their own words, and they get Claude's answers as written. The narrow subject doesn't make it non-promptable.